**A command-sourced plugin changed, but the Claude Code session still uses the old version**

Normally a plugin with a `command` source updates itself within a running interactive Claude Code session: a different hash of the command's output leads to a new installed version and an automatic reload. There is one case where the session stays on the previous version, which is when the reload would invalidate that session's prompt cache. The new version is installed, and you bring it into the session by running `/reload-plugins --force`.